Ines has just joined a software startup as its first security engineer. In her first week she wants to see which safeguards exist on the company's Claude organization and how each one currently stands.

The Claude Compliance API covers this under the name security posture. The endpoint gets an organization's security controls together with their current results:

```
GET /v1/compliance/organizations/{organization_id}/security_posture
```

To call it, Ines puts the startup's organization identifier in place of the path parameter `{organization_id}`. The endpoint fits her question because it returns both halves of what she asked about: the controls themselves and their results as they currently stand. It is separate from the neighbouring `/v1/compliance/organizations/{organization_id}/settings` endpoint, which retrieves an organization's effective settings.